**How to turn on server-side fallback for Claude Fable 5 (Python SDK)**

When a request to Claude Fable 5 appears to violate Anthropic's safeguards, the Messages API returns a classifier block. The HTTP status is 200, `stop_reason` is `"refusal"`, and a `stop_details` object carries `type: "refusal"`, a `category` and an `explanation`. Server-side fallback, enabled with a beta header, has the API retry such a turn on Opus 4.8 for you.

1. Check your platform and models. As of the Claude Cookbook guide of June 9, 2026, automatic fallback was supported on the Claude API and Claude Platform on AWS, and Fable 5 to Opus 4.8 was the only supported pairing. Anthropic expected to expand this.

2. Install the Anthropic Python SDK at the version that guide uses:

```bash
pip install -U "anthropic>=0.108.0"
```

3. Supply your key. `Anthropic()` reads `ANTHROPIC_API_KEY` from the environment, so export it in your shell or put it in a `.env` file and load that file with `load_dotenv()`.

4. Send the request with the beta name and the `fallbacks` list:

```python
from dotenv import load_dotenv
from anthropic import Anthropic

load_dotenv()
client = Anthropic()

response = client.beta.messages.create(
    model="claude-fable-5",
    max_tokens=1024,
    messages=[{"role": "user", "content": "Hello, world"}],
    betas=["server-side-fallback-2026-06-01"],
    fallbacks=[{"model": "claude-opus-4-8"}],
)
```

Over raw HTTP, the same settings are the header `anthropic-beta: server-side-fallback-2026-06-01` and the body field `"fallbacks": [{"model": "claude-opus-4-8"}]` beside `"model": "claude-fable-5"`.

If Fable 5's classifiers block the turn, the API automatically retries it with Opus 4.8 within that one call. The response is annotated so that your code can tell what happened.